A fitness-coaching app has two buttons in its chat, "Log a workout" and "Build my training plan", plus a free-text box. The developer wants Claude to work hard only on demanding turns. Per-message effort on the Claude API changes effort (how many tokens the model spends) between user turns and keeps the cached prefix, but something still has to decide which turns are hard. There are two ways. Where the application knows the task type, it can use that: the logging button gets a low level and the plan button a higher one. For free text, a classifier can label each message first. The classifier adds its own wait before the real request, and it will mislabel some turns. Both the delay and the mistakes count in the result, so the eval should time and score the turn with the classifier included.